Your machine's clock and the server's clock can disagree, and one comparison in Claude Platform's Plugins API is sensitive to that. A build script that notes the local time of its first Create a plugin attempt may later test whether a conflicting plugin, reported by `409 plugin_name_taken`, was created before that moment. A strict comparison could reject a plugin that the script itself made. Leave room for the clock difference when you compare your recorded time with the plugin's `created_at`.